**Newer model, bigger bill?**

*I expected an upgrade from Claude Mythos 5.1 to raise our spend per token. What are the actual numbers?*

Prices go down. Moving from Claude Mythos 5.1 or Claude Fable 5.1 to Claude Mythos 5.2 or Claude Fable 5.2 changes the rates per million tokens as follows:

| Token type | 5.1 models | 5.2 models |
|---|---|---|
| Input | $10 USD | $8 USD |
| Output | $50 USD | $40 USD |
| Prompt cache reads | $0.25 USD | $0.20 USD |

For 2 million input tokens, 500,000 output tokens, and 20 million tokens of cache reads, those three items total $50 USD on a 5.1 model and $40 USD on a 5.2 model. Cache read prices differ by model, so these figures apply only to these four models.